**Test plan: a mistyped profile name**

Our developer tooling calls the Claude API through the `ant` CLI and through the Anthropic SDKs. All of them read `ANTHROPIC_PROFILE`, which names a stored profile of settings and tokens. These tests record what a typo does. The real profile is `build`, it is the active one, and `biuld` doesn't exist.

```sh
ANTHROPIC_PROFILE=biuld ant models list    # tests 1 to 3
ant --profile biuld models list            # test 4
```

These are the two ways to choose a profile for one `ant` command: the environment variable and the flag.

**Test 1: `ant` 2.17.0 or later, no key or token exported.** Expect an error.

**Test 2: `ant` 2.17.0 or later, `ANTHROPIC_API_KEY` or `ANTHROPIC_AUTH_TOKEN` exported.** Expect no missing-profile error, so the typo can go unnoticed.

**Test 3: `ant` before 2.17.0, with no key, token, federation or platform settings.** Expect silence about the profile. The CLI skips `biuld`, makes no attempt with the active `build` profile, and sends the request with no credential.

**Test 4: `ant` 2.17.0 or later, using the flag.** Expect failure, because `--profile` rejects a profile that doesn't exist or isn't logged in, unless `--api-key-stdin` or `--auth-token-stdin` supplies a credential.

**Test 5: a current SDK with the variable set to `biuld`.** Expect an error. Current SDKs don't fall through when the named profile is absent.

**Test 6: the TypeScript SDK before 1.0 or the PHP SDK before 1.0.** Expect the nonexistent profile to be skipped, where current SDKs would raise an error.